**Q: We already have a cloud agreement and we run our own pipelines. I assumed Claude PR review meant using the managed service. Is that the only option?**

No. The managed Code Review service is the fastest start, but you can also run Claude's pull request review in your own CI with the claude-code-action. Choose the claude-code-action when you need control of the pipeline or when you want API calls routed through your own cloud agreement, and both conditions describe your team. Where needed, the model calls can go through Amazon Bedrock, Google Cloud's Vertex AI, or Microsoft Foundry. The claude-code-action also runs the fix loop, in which tagging `@claude` on a review comment makes Claude address the comment and push the fix.